**Q: What happens if I tweak an earlier message and resend the conversation with its thinking blocks? Does the Messages API just ignore them?**

By default it returns an error if preserved thinking covers your account and model. The trigger is any modification to the system prompt, tools, or messages that precede a prior thinking block, the encrypted record of Claude's reasoning. A modified request succeeds only when you opt in to have the affected blocks dropped, which can significantly increase output tokens.

Affected are all API accounts on Claude Fable 5.2 and Claude Mythos 5.2, plus accounts created on or after August 31, 2026 (00:00 UTC) on Claude Fable 5.1, Claude Opus 5.5, Claude Sonnet 5.5, and Claude Haiku 5.5.